**Q: What URL do I hit to get all the plugin marketplaces in my org? And what goes in the body?**

Nothing goes in the body. List Plugin Marketplaces, part of the Plugins API in the Claude API, is a plain GET request:

```
GET https://api.anthropic.com/v1/organizations/plugin_marketplaces
```

Query parameters aren't needed for a basic call either, apart from one case: a key with no organization of its own must always pass `organization_id`. The response lists the marketplaces that Plugins live in, newest first, covering the organization's own and its members' personal ones. Only Claude Enterprise organizations can use the Plugins API. Claude Platform (Claude Console) organizations and organizations with HIPAA readiness enabled cannot.